**Design note: where our Claude API client sets `eager_input_streaming`**

**Background.** `eager_input_streaming: true` is a setting on a tool definition in the Claude API. It switches off the buffering that the API otherwise applies to that tool's input parameters. Fragments of input then stream while they are being generated, they are longer, and the first one comes immediately.

**Decision.** We follow the recommended default. Whenever a request is streamed and defines user-defined tools, every one of those tools gets `eager_input_streaming: true`. A request counts as streamed in these cases:

- it is made with `client.messages.stream(...)`;
- it passes `stream=True`;
- it runs through the SDK tool runner (beta) with streaming on.

**Exclusions.** The field is left out in three situations.

1. Non-streaming requests omit it, since the API ignores it there.
2. Server tools such as `web_search`, `code_execution` and `mcp_toolset` omit it, since it is not a valid field on them. A streamed request that mixes `web_search` with our own `write_file` tool sets it on `write_file` only.
3. Clients that have no way to handle invalid JSON omit it.

**Effect on event handling.** The sequence of stream events is the same with or without the setting: one `content_block_start`, some number of `input_json_delta` events, and a `content_block_stop`. Our handlers need no new event types. Two things differ: the timing of the events and the validation guarantee. By default the API validates a parameter before sending it, and eager streaming gives that up, which is the reason for the third exclusion.